**When an MCP client lacks the elicitation mode a server needs**

A Model Context Protocol (MCP) server may need user input through a form or through a URL, the two modes of elicitation, and find that the client never declared that mode. Servers must not use an undeclared mode. Under protocol version `2026-07-28`, each request carries an `elicitation` capability, where an empty object `{}` means form mode alone and the following value means both modes:

```json
{ "form": {}, "url": {} }
```

If the required mode is absent from that declaration, the right response from the server is a `MissingRequiredClientCapabilityError`.